**Q: Claude Code Migration Kit, Step 1. Which files come out, and where do they go?**

Step 1 of Anthropic's Claude Code Migration Kit, "create the map and the rules," has three artifacts listed against it in the kit's CLAUDE.md:

- The rulebook is at `migration/RULEBOOK.md`, copied from `templates/`.
- The gap inventory is at `migration/inventory.tsv`, created by prompt 02.
- The work manifest is at `migration/manifest.tsv`, created by prompt 01's closing action through `scripts/make_manifest.py`, and it is the input to Step 3 (translate everything).

The dependency map lives in `migration/depmap/` and holds edges.tsv, order.txt and cycles.txt. It is created by the `scripts/depmap_*` scripts.